**I thought all the "distinct" numbers turn into estimates over a date range. Can I trust a monthly total of projects and artifacts created?**

Yes, those two are exact. When you call List User Activity (`GET /v1/organizations/analytics/users`, Claude Enterprise, `read:analytics` scope) in date-range mode, with `starting_date` and an optional `ending_date`, both `chat_cowork_unified_metrics.chat.distinct_projects_created_count` and `chat_cowork_unified_metrics.sessions.artifacts_created_count` carry no approximation. A creation happens on exactly one day, so the daily counts cannot overlap, and adding them across the window gives the exact number of distinct creations. Both fields cover activity recorded while members had Chat and Cowork unified turned on. Recent data may still be revised by a few percent over the following days.